Omar, a systems administrator, places the MCP Inspector behind the company's reverse proxy at `https://inspector.example.com`. Developers who go through the proxy to test their Model Context Protocol servers are turned away.

Two checks are involved. First, behind TLS or a reverse proxy, the browser's `Origin` header becomes the public origin, which won't match the host that the Inspector binds. Omar allows it explicitly:

```
ALLOWED_ORIGINS=https://inspector.example.com
```

Second, a proxy may rewrite the `Host` header. If it rewrites `Host` to a name that is not in `ALLOWED_ORIGINS`, the backend answers `403` unless that name is also allowed:

```
MCP_INSPECTOR_ALLOWED_HOSTS=inspector.example.com
```

A leading dot, as in `.example.com`, covers a domain and its subdomains. If the developers also use MCP Apps, Omar must additionally set `MCP_SANDBOX_FULL_ADDRESS` to the sandbox's public address. Authentication stays on throughout.